Six categories organize the first pass through a clinical note: evaluation and management (the visit itself), ancillary services alongside the visit, procedures and surgery, laboratory and pathology, imaging, and medicine services. Going through them, Claude builds a list of every distinct billable service that was performed at the encounter being coded. That listing work is Step 1 of `procedure-coding`, the CPT and HCPCS Level II coding skill in Anthropic's anthropics/healthcare GitHub repository.